**What happens when an IAM caller names no role on Amazon Bedrock**

The outcome is uncertain when someone signed in as an IAM role creates a Claude Managed Agents session on Amazon Bedrock (beta) without stating a role. The call may return a 400 error, the session may inherit the role set on the agent, or Amazon Bedrock may add one. This applies when neither the current field nor the older `role_arn` is sent. To know which role the session runs as, fill in `execution_identity`:

```json
{
  "agent": "<agent ID>",
  "environment_id": "<sandbox ARN>",
  "execution_identity": {"type": "aws_role", "role_arn": "<role ARN>"}
}
```